A last-call message and an elapsed-time clock are signals, counts that an application shows a Claude model, and they carry a risk that varies by model. Some Claude models read harness text (text added by the application's agent code) as a possible prompt injection when it appears inside a tool result or straight after one. A developer should review Anthropic's migration guidance for the target model before adding any signal on the Claude API.